The self-hosted Claude Managed Agents server behind a newsroom's research assistant is running, yet its readiness probe returns `503`. The credential that it uses for model calls was revoked that morning.

This is the default behavior. The server checks its inference credential for the readiness probe once per `health.check_interval`, which defaults to `60s` and can't go below `5s`. While the inference provider (where the server sends model calls) rejects that credential, the probe answers `503`, because `health.upstream_affects_readiness` defaults to `true`.

Supplying a credential that the provider accepts removes the cause. If the team wants more frequent checks, or doesn't want a rejected credential to turn the probe to `503`, the YAML settings file takes either or both of these keys:

```yaml
health:
  check_interval: 15s
  upstream_affects_readiness: false
```